**We don't want git on end-user machines. Can Claude Desktop on 3P pull our plugin catalog from our artifact repository instead?**

Yes. A plugin marketplace can be served over HTTPS as static files from a web server, an artifact repository, or an object store, and devices then don't need git to fetch it. The download follows the same proxy and TLS path as the rest of the app.

Serve the plugin archives and `marketplace.json` (the catalog listing them) from one HTTPS origin. Claude Desktop sends the marketplace credential to that origin only. One exception on git: if an entry's `source` points at a git repository instead of an archive, devices before Claude Desktop 20.12914.0 still need Git.